**Pro, Max, Ultra, Team, Enterprise: who can publish pages from Claude Code**

If your plan is Pro, Max, Ultra, Team, or Enterprise, it is one of the plans on which Claude Code can turn session output into a live, interactive page on claude.ai. The plan alone does not settle the question, since other requirements have to be met as well. The feature these five plans include is called artifacts, and each artifact is a page published from a Claude Code session to a private URL.